**Troubleshooting `inference_geo` in Claude Managed Agents (beta)**

The field `model.inference_geo` pins the geography that serves an agent's model requests. It is checked when the agent is saved, again when a session is created from the agent, and again on each turn of that session. The point of failure suggests the cause. Start by reading the workspace's residency policy on the Admin API: the workspace's `data_residency` block holds `allowed_inference_geos` (a list of geos, or the literal `"unrestricted"`) and `default_inference_geo`.

**Saving the agent returns a 400.** The requested geo is not in `allowed_inference_geos`. Membership is required whenever that field is anything other than `"unrestricted"`. Pick a geo from the list.

**An agent that used to work can no longer start sessions.** Check whether a workspace admin narrowed `allowed_inference_geos` after the agent was saved. Existing pins are not grandfathered, so new sessions from an agent whose geo is now disallowed are rejected.

**A running session refuses its next turn.** The same policy change explains this. Per-turn validation is intended behavior, and it applies to sessions that began before the list was narrowed.

**A multiagent roster has mismatched geos.** The coordinator and every roster member must either all carry the same `inference_geo` or all leave it unset. A pinned coordinator with an unpinned member breaks the rule, and so do two different geos.

**The pin vanished after an update.** An `agents.update` call probably sent `model` without `inference_geo`. Because `model` is replaced whole, the omission clears the pin. Restore it with the Python SDK:

```python
client.beta.agents.update(
    agent_id,
    model={"id": "claude-sonnet-5-5", "inference_geo": "us"},
    betas=["managed-agents-2026-04-01"],
)
```